**Before and after: Claude Code 2.1.69 and 2.1.70**

The table compares earlier behavior in Claude Code, Anthropic's agentic coding tool, with what two consecutive releases delivered.

| Area | Before | After | Version |
|---|---|---|---|
| Sonnet 4.5 users on Pro, Max and Team Premium | On Sonnet 4.5 | Migrated automatically to Sonnet 4.6 | 2.1.69 |
| Voice speech-to-text languages | 10 fewer | 20 in total | 2.1.69 |
| Pending plugin changes | No `/reload-plugins` command | `/reload-plugins` activates them without restarting | 2.1.69 |
| Remote Control `/poll` rate while connected | Every 1–2 seconds | Once per 10 minutes | 2.1.70 |

The 10 languages that joined voice input in 2.1.69 were Russian, Polish, Turkish, Dutch, Ukrainian, Greek, Czech, Danish, Swedish and Norwegian.

The model migration required no action from the affected users, and the plans it named were Pro, Max and Team Premium.

Alongside `/reload-plugins`, version 2.1.69 added a skill, `/claude-api`, for building applications with the Claude API and Anthropic SDK.

The polling change in 2.1.70 lowered server load by roughly 300×. The 10-minute rate applies only while Remote Control is connected. Loss of the transport immediately wakes fast polling, so reconnection was not affected.